**Can I rename Claude's computer use toolset?**

*I'd like the tool to show up as "desktop" in our logs. Could I set a `name` on the entry, or keep the older version beside it under the old name?*

Neither works on the Claude API. A `computer_toolset_20260801` entry must not include `name`: the toolset version fixes the names of its member tools (`screenshot`, `left_click`, `type` and the rest), and a request that sends `name` fails with an `invalid_request_error`.

The entry also can't be declared in the same request as a `computer_20251124` entry or any other tool named `computer`. For log labels, do the mapping in your own code. Each call arrives as a `tool_use` block whose `name` is the member and which carries `"toolset_name": "computer"`.